**Claude Sonnet and Claude Haiku on Anthropic-hosted Foundry and Google managed**

Claude Sonnet 5.6, Claude Sonnet 5.5, Claude Sonnet 5, and Claude Sonnet 4.6 all support adaptive thinking through the Messages API on Microsoft Foundry (hosted on Anthropic). Claude Haiku 5.5 does too, as the lone Haiku entry. The same five models have the same support on Claude Models on Google Cloud (Google managed). With adaptive thinking, the model weighs how complex the input is and may return a response with no thinking block, so code must handle both cases.